Staff at a state environmental agency have used Claude for Government for months, and Aisha, the tenant administrator, is about to connect the agency directory. A colleague suggests wiping the current accounts first to avoid clashes. That step is unnecessary: connecting SCIM, the protocol that lets an identity provider push users and groups, keeps existing accounts.

Each directory entry links to the account with the same email address. The link forms when a provisioning rule, a rule that places directory users in an organization by group, names that person's organization. At the latest, it forms at the person's next sign-in once they are in an organization. Aisha should keep one timing limit in mind: a deactivation in the directory reaches an account only once that account is linked.